**`attestation` on an automatic control: always an accepted risk**

In Security posture results from the Claude Compliance API, the `attestation` field of an automatic control (one rated by a check of its current value) displays only one kind of attestation, the accepted risk. Other kinds never appear there. With a failing check and the accepted risk in effect, the control reports `status` `failed_check_accepted_risk` and `rating` `passed`, and the Security posture page labels it Passed. The field is `null` for as long as the check passes on the value that was accepted.